While planning a 3D-printed enclosure for a garden sensor, Kwame keeps his notes and reasoning in a conversation with Claude. Each time he needs a basic shape added or wants to check something in the model, he has to leave that conversation and hunt through Autodesk Fusion.

The Fusion MCP server removes that switch with a feature its Claude marketplace listing calls live command execution. The server connects Claude to a live Autodesk Fusion session and runs Fusion operations without the user leaving Claude. The listing gives three examples: creating primitives (basic solid shapes), applying modifications, and querying design data.

Kwame can therefore ask Claude to create a primitive for the enclosure, apply a modification to it, and query the design data, all from the same conversation. Fusion must be running locally with its MCP server enabled.